`seedance-2.0-r2v`, Seedance 2.0 reference-to-video or R2V, is what the QuickDesign skill treats as the universal default for everything UGC (user-generated content). The skill, which lives in the anthropics/claude-plugins-community GitHub repository, says defaults must come from R2V rather than from the image-to-video model `seedance-2.0-i2v`. It still includes a card for i2v, so that the agent can spot the rare occasions when i2v is the right call and can document why.